Stage lighting cues at a touring concert can be changed by asking an assistant, which has `claude-opus-5-6` call a Go function that drives the rig. The first draft fires that function whenever a tool call shows up anywhere in a reply.

Presence is the wrong test. With the Claude API's Go SDK, a manual loop should execute tools only when `resp.StopReason` equals `anthropic.StopReasonToolUse`. Under any other stop reason, such as `max_tokens`, the call may have been cut off partway. Apart from `tool_use`, only `pause_turn` (a server-side tool at its iteration limit) keeps the loop alive, and it re-sends without running anything:

```go
if resp.StopReason == anthropic.StopReasonPauseTurn {
    // count resumes here and abort once pauses > 5
    continue
}
if resp.StopReason != anthropic.StopReasonToolUse {
    break
}
// safe to execute tool calls from here
```

The beta `BetaToolRunner` likewise declines to run a call that `max_tokens` truncated.